Suppose a question needs a web search, then a follow-up search prompted by the first results, then a code execution. With the Claude API, an application can send a single request and get one response after all of that work is done. Claude judges between steps whether to keep going, while Anthropic runs each operation on its own infrastructure. This behavior belongs to server-executed tools and is called the server-side loop. Unlike client tools, which need the application to run each call, server tools normally finish without it, unless the loop pauses or a client tool is also called.